**Glossary: the files behind a hill-climbing report**

The `/claude-api hillclimb` workflow improves a Claude-powered app by repeatedly changing it and rerunning a fixed eval. The terms below describe its default on-disk layout, which applies when you start fresh. A project with its own results layout keeps that layout.

**Case and rep.** A case is one eval prompt. A rep is one run of that case.

**Variant.** The baseline or a later round (`v1`, `v2`, and so on), each in its own directory.

**`_state.json`.** Loop state plus report configuration. Its progress-tracking keys look like this:

```json
{"current_round": 2, "reps": 2, "approve_each_round": false,
 "best": {"round": 1, "test_score": 0.70},
 "train_ids": ["case_01"], "test_ids": ["case_02"]}
```

They give the round in progress, the reps per case, the best round so far with its test score, and the case ids in the train and test splits.

**`results.jsonl`.** A variant's raw results, with one JSON row for every case and rep.

**`summary.json`.** An optional header for one variant. `description` says what changed, `target` names what was touched (`system_prompt`, `skill`, `tools` or `code`), and `suspicious` flags a result you doubt. Each field may be omitted. Despite the name, it holds no aggregate statistics, because the report recomputes those from `results.jsonl`.

**`traces/<id>_rep<k>.json`.** The verbatim transcript of rep `k` of case `id`.

**`trajectory/scores.tsv`.** A grid with a row for each case and a column for each round, where a cell is that case's mean score on the primary metric. Unlike the four files above, it is derived. The full report builder and the lite one both generate it in the same way from the `results.jsonl` files, which keeps it from drifting away from them.